# Before you start the worker: a checklist for Python hosts

Run through these items on a host that will serve an internal MCP server's tools to a Claude Managed Agents (beta) agent from a self-hosted sandbox. The worker is the MCP client, and the server's tools are already declared on the agent as custom tools.

- [ ] **Packages.** The Anthropic SDK's client-side MCP helpers turn the server's tools into runnable tools that the worker accepts, and they depend on an MCP SDK. Install both with `pip install "anthropic[mcp]" "mcp>=1.24"`.
- [ ] **Environment variables.** `ANTHROPIC_ENVIRONMENT_KEY` and `ANTHROPIC_ENVIRONMENT_ID` are set. The key goes to `AsyncAnthropic(auth_token=environment_key)` and to the worker.
- [ ] **Working directory.** `/workspace`, or whichever directory you pass as `workdir`, already exists. It must be there before the worker starts.
- [ ] **Matching tool lists.** Each MCP tool was declared as a `custom` tool, with `name`, `description`, and `inputSchema` carried over to `name`, `description`, and `input_schema`. If the server paginates, all pages were declared and the worker lists the same ones.
- [ ] **Timeout.** The MCP session has a read timeout, so a hung call becomes an error result and does not stall.

The core of the worker should look like this:

```python
async with (
    streamable_http_client(MCP_SERVER_URL) as (read, write, _),
    ClientSession(
        read, write, read_timeout_seconds=timedelta(seconds=60)
    ) as mcp_session,
    AsyncAnthropic(auth_token=environment_key) as client,
):
    await mcp_session.initialize()
    listed = await mcp_session.list_tools()
    mcp_tools = [async_mcp_tool(tool, mcp_session) for tool in listed.tools]
    await EnvironmentWorker(
        client,
        environment_id=environment_id,
        environment_key=environment_key,
        workdir="/workspace",
        tools=lambda env: [*beta_agent_toolset_20260401(env), *mcp_tools],
    ).run()
```

Import `async_mcp_tool` from `anthropic.lib.tools.mcp` and `EnvironmentWorker` from `anthropic.lib.environments`.